Anthropic's moderation cost estimate for Claude models a social media platform with five assumptions: 1B posts per month, 100 characters per post, 1 token per 3.5 characters, 3% of messages flagged, and 50 output tokens for each flagged message. These produce 28,600 MTok (million tokens) of input and 1,500 MTok of output every month. The figures are based on the batch processing prompt in the content moderation guide, and actual costs might differ.